A producer at a small strategy-game studio is told to have a whole web store built, start to finish. She opens the Xsolla AI Toolkit plugin for Claude, sees eight skills, and wonders which comes first. The answer is `shop-setup`. Its description calls it the orchestrator and entry point for building a complete Xsolla Headless Shop, and says "START HERE" for any request to build a shop end to end. An Xsolla Headless Shop is an AI-assembled storefront made from three parts: Login, the Store API and the Headless Checkout SDK. Because her request covers the entire store and not just one piece such as sign-in or checkout, the producer begins with `shop-setup` instead of picking among the toolkit's other seven skills.